Traffic to an outdoor gear shop's site jumped in the third week of the month, and the e-commerce manager wants to know what caused it and whether something outside the company played a part.

The `performance-report` skill in Anthropic's Marketing plugin (knowledge-work-plugins repository) handles such questions in two report sections. Trend Analysis covers the week-over-week or month-over-month performance trend, notable inflection points and what caused them, seasonal or cyclical patterns, and comparison to benchmarks or targets. The third-week jump belongs there as an inflection point.

Insights and Observations covers patterns that are not obvious from the metrics alone, audience behavior, content or creative themes that resonated, and external factors that may have influenced performance, such as seasonality, news and competitive moves. That section is where the manager looks for outside influences.